**`events.stream` plus `events.list`: order of calls (Python)**

`client.beta.sessions.events.stream(session.id)` sends only new events of a Claude Managed Agents session. A client using async tools (the agent works while calls run) opens it first, then lists history, keeping events with `processed_at`. It notes every existing result before handling history and stream together, skipping IDs it has seen.

```python
with client.beta.sessions.events.stream(session.id) as stream:
    history = [e for e in client.beta.sessions.events.list(session.id) if e.processed_at]
    for event in history:
        note_result(event)  # records calls that have a result
    # handle() skips seen IDs and returns True when the turn is over
    if any(handle(event) for event in itertools.chain(history, stream)):
        return
```